To stop Claude from sending or forwarding Outlook messages, touching drafts, moving or labeling mail, and altering categories, inbox rules and automatic replies, an organization removes three permissions from the Microsoft 365 connector. The change is made in the Microsoft Entra Admin Center and concerns work or school accounts. The permissions to revoke are Mail.Send, Mail.ReadWrite and MailboxSettings.ReadWrite.